**Questions and answers on the novelty screen in `/ip-legal:invention-intake`**

*What is the novelty screen?*
It is Screen 1 of the invention-intake skill in the ip-legal plugin of Anthropic's claude-for-legal repository. It asks whether an invention disclosure describes something new.

*Does it establish that an invention is novel?*
No. A full novelty analysis needs a prior-art search, and this screen reads only the disclosure's own description for self-evident problems.

*Which descriptions draw a 🔴 red flag?*
The skill lists four. One is "We just applied [known technique] to [new domain]," illustrated by applying gradient boosting to predicting customer churn. Another is "It's like [existing product] but for [X]," which the skill calls Uber-for-dog-walking framing. A third is the disclosure saying for itself that competitors do something similar, which puts novelty in question. The fourth is a feature of an existing public product with minor tuning.

*Which earn a ✓ green flag?*
There are three. A new mechanism counts, meaning a new way of doing the thing as opposed to a new application. A new combination counts when its result is unexpected and not just additive. Solving a problem the field had not solved counts when the disclosure explains why prior approaches failed and how this one doesn't.

*Is a speed or cost gain enough?*
Not on its face. The skill says "faster," "smaller" and "cheaper" are sometimes unexpected and sometimes obvious.

*What happens to unclear cases?*
Anything ambiguous is flagged 🟡, and the prior-art search settles it.